**Q: I assume the clinical-trial-protocol skill from anthropics/healthcare makes participants fast for the blood count, like most lab draws. Right?**

No. In protocol Section 8.2, the skill in Anthropic's healthcare plugin specifies a complete blood count (CBC) with differential, run on an automated hematology analyzer, and states that fasting is not required. Fasting comes up only for the chemistry panel, where the protocol should specify whether it is required for glucose. That panel is a comprehensive metabolic panel, with creatinine clearance calculated by the Cockcroft-Gault equation. Coagulation tests (PT/INR and aPTT) and urinalysis are added if they are relevant to the study, and the reference ranges are the local lab's normal ranges.